A finding about a supplier needs to say what role the supplier played in a defect and how sure that judgment is. Anthropic's claude-for-manufacturing plugin offers three answers to each question in its supplier-caused flag contract. The role can be `supplier_caused`, `supplier_contributing` or `not_supplier_caused`, and the certainty can be `high`, `medium` or `low`. Both answers are mandatory, and they are held in the enums named `determination` and `confidence` respectively.